Who does what? That is the first question at a craft brewery on Claude Enterprise, where the DevOps engineer wants Claude in claude.ai to query a batch-tracking MCP server. She has shell access to a Linux box and assumes she can finish the job alone.

The feature that fits is an MCP tunnel, and its Docker Compose setup takes two roles. The engineer deploys the tunnel stack, the software that runs on the Linux host, and runs the commands in bash or zsh. An Owner, meaning an Owner or Primary Owner of the organization, does the steps in claude.ai, such as creating the tunnel and its tokens. Once the stack is deployed, the batch-tracking server is added as a connector.

If the brewery deployed to Kubernetes, she would set up the tunnel with Helm instead of Docker Compose.